**How can I tell which version of my skill is newest, and what if that version didn't come from Terraform?**

Look at `latest_version_id` on the `anthropic_skill` resource. With the Anthropic Terraform provider, every apply that changes one of the skill's files publishes a new version, and that attribute shows the newest one.

A version that someone publishes outside Terraform gets noticed at the next plan, which shows a "Skill changed outside Terraform" warning. Don't expect a diff, because the plan can't show what changed in the skill's files. It proposes to publish the files that your configuration declares as a new version, and the next apply does so. If the outside edit should stay, copy it into your declared files before you apply.